**Worked example: linking an Azure subscription in the Verification Portal**

Priya's company uses Claude in Microsoft Foundry for an internal coding assistant, and she wants to link its Azure subscription to the company's Anthropic organization through Anthropic's Verification Portal.

She first confirms that the job is hers. If the company's customers used Claude through its product on Claude in Microsoft Foundry, she would stop, since in that case the Anthropic account team links the Foundry organization and the company doesn't link the subscription itself. Only employees use this assistant, so she continues.

Next she checks the Azure prerequisite: the subscription must already have a Claude model deployed in Microsoft Foundry. It does.

On the portal's linked accounts page, she clicks **Link account** and selects Microsoft Azure. Azure needs two identifiers, the subscription ID and the directory (tenant) ID. She enters both and clicks **Next**, and the portal shows the setup for that subscription.

Priya isn't an Azure admin, so she passes the commands to colleagues, along with the directory (tenant) ID:

1. The first command goes to Tomás, who holds the Microsoft Entra role Cloud Application Administrator.
2. The second goes to Lena, an owner of the subscription.

Lena asks what Anthropic will be able to see. The setup assigns Anthropic the Reader role on the subscription. That role can view the subscription's resources and settings, and it can also view some data, such as logs. Once both commands have run, Priya clicks **I've granted access** in the portal.